# Raw data definitions in the Zoom Video SDK for Windows

Raw data, in the Zoom Video SDK for Windows, means the audio and video buffers themselves: `AudioRawData` carries 16-bit PCM audio and `YUVRawDataI420` carries a video frame with Y, U and V buffers. The Windows API reference in the partner-built Zoom plugin (anthropics/knowledge-work-plugins) lists the enums and headers that accompany this kind of work.

One enum concerns memory. `ZoomVideoSDKRawDataMemoryMode` offers two modes for raw data, stack and heap. Another concerns picture size: `ZoomVideoSDKResolution` has five values, from 90P to 1080P.

```cpp
enum ZoomVideoSDKRawDataMemoryMode {
    ZoomVideoSDKRawDataMemoryModeStack,
    ZoomVideoSDKRawDataMemoryModeHeap
};

enum ZoomVideoSDKResolution {
    ZoomVideoSDKResolution_90P,
    ZoomVideoSDKResolution_180P,
    ZoomVideoSDKResolution_360P,
    ZoomVideoSDKResolution_720P,
    ZoomVideoSDKResolution_1080P
};
```

Three core headers hold definitions. Raw data types belong to `zoom_sdk_raw_data_def.h`, structures and enums to `zoom_video_sdk_def.h`, and platform definitions to `zoom_video_sdk_platform.h`.

Feature headers are kept apart in a `helpers/` folder. Most follow the pattern `helpers/zoom_video_sdk_<name>_helper_interface.h`, where the name is user, audio, video, share, chat, recording, livestream, livetranscription, phone or video_source. Two break the pattern by omitting `_helper`. One is the raw audio sending header, `helpers/zoom_video_sdk_audio_send_rawdata_interface.h`, and the other is the command channel header, `helpers/zoom_video_sdk_cmd_channel_interface.h`. The video source header keeps the usual form as `helpers/zoom_video_sdk_video_source_helper_interface.h`.